# Choosing thinking and tool settings for a Message Batch request

Every request sent to `POST /v1/messages/batches` in the Claude API carries its own `params` object of Messages API parameters. Four questions settle the optional thinking and tool settings for a request.

**Who should decide how much Claude thinks?** Set `thinking` to `{"type": "adaptive"}` if Claude should decide when and how much to think. Pick `{"type": "enabled"}`, known as manual extended thinking, if you want to set the amount yourself through `budget_tokens`, which must be at least 1,024. Check the chosen model first, because both the accepted `type` values and the behavior when `thinking` is omitted depend on the model.

**How large should `max_tokens` be?** This parameter is the maximum number of tokens to generate before stopping, and thinking tokens count toward it. Size it for the thinking and the answer together.

**Which kind of tool does the task need?** The Claude API has two types, client tools and server tools. With a client tool, you run the tool yourself using the input from the model's `tool_use` block and can send the output back in a `tool_result` block. That flow does not describe server tools, such as the web search tool, since each one has its own documented behavior. A request that uses server tools can also call the model more than once, and `max_tokens` applies to each call, so `usage.output_tokens` can exceed `max_tokens`.

**How freely may the model use the tools?** The optional `tool_choice` parameter covers four cases. It can direct the model to one specific tool, have it use any available tool, let it decide by itself, or keep it from using tools at all.